**Q: I saw something called tres-onboarding mentioned in a plugin listing. What is it, and where does it come from?**

It is one of the skills in the TRES Finance plugin for Claude Code, the official plugin from TRES Finance for blockchain accounting workflows, ledger management and transaction analysis. The plugin is in the anthropics/claude-plugins-community GitHub repository, and this skill's instructions are in `tres-finance-plugin/skills/tres-onboarding/SKILL.md`. Its job is to orchestrate the end-to-end onboarding of a new entity, customer or account into TRES Finance, which means taking the user through the whole setup sequence from the first wallet upload onward and calling the plugin's other skills along the way.